**`account_advisor_memory_enabled` update (Compliance API)**

`account_advisor_memory_enabled` is the `type` of the `AccountAdvisorMemoryEnabled` object, an entry in the `updates` array of a `claude_user_settings_updated` activity returned by the Claude Compliance API at `GET /v1/compliance/activities`. It records that the user changed their own setting that turns the account advisor's memory on or off, in the organization named in the event. Its `current_value` and `previous_value` fields are optional, and each holds a boolean or null.

```json
{
  "type": "account_advisor_memory_enabled",
  "previous_value": true,
  "current_value": false
}
```